Between approval and activation of sign-up from your connector (beta), the Claude Console gives no distinct sign that a connector passed review. Resubmitting during that gap is the wrong move; asking Anthropic support is how you confirm approval. Until Anthropic actually enables the **Continue with Claude** dialog box, the connector's **Sign-up with Claude** column goes on displaying **Test link only**.